Four arguments describe where Claude API traces should go in this Python example: the observability platform's OTLP endpoint URL, the headers that authenticate with it, the span content mode, and the workspaces covered. Delivered data sits with the service you chose, outside Anthropic, and follows that service's retention and access controls. With admin credentials, the Anthropic Python SDK takes these arguments in `client.organization.telemetry_destinations.create`, whose result carries the new destination's `id`:

```python
client = anthropic.Anthropic()
destination = client.organization.telemetry_destinations.create(
    endpoint_url="https://gateway.example.com/otlp",
    headers={"authorization": "Bearer YOUR_OBSERVABILITY_API_KEY"},
    traces={"content_mode": "metadata_only"},
    workspaces={"type": "all"},
)
print(destination.id)
```